**Memory in the Research Desk's weekly memo task**

The Research Desk, an equity research sample from Anthropic's anthropics/cwc-workshops repository built on Claude Managed Agents, keeps its knowledge in a shared memory store that outlasts any single session. Its weekly memo prompt, `memo_task.md`, uses that desk memory at three points: one read and two kinds of write.

The read comes early. Before looking for new filings, the agent is instructed to go through the desk memory under `/companies/`, learning what the desk already knows and which filing each note covers. This establishes the reference point for the next step, because the test for each watchlist company is whether a new 10-K or 10-Q (the annual and quarterly reports filed with the SEC) has appeared since the desk's note.

The first kind of write goes back into the company notes. Where a company has a new filing, the prompt calls for a "focused update," meaning that the agent refreshes the numbers and risk changes and then updates the company's memory note. A cap applies when new filings are numerous: if there are many, only the three most significant companies receive this treatment.

The second kind of write is the memo. One copy goes into the desk memory under a dated name, and another goes to the session's output file:

```
/memos/<today>-weekly.md
/mnt/session/outputs/weekly-memo.md
```

Company notes therefore live under `/companies/` while memos live under `/memos/`. The prompt also fixes how the run ends: "Your final reply is the memo itself."